A climate researcher connected her workstation to Claude Science with the **Add compute** command. Claude's analysis code keeps failing to reach things that her own scripts reach without trouble.

On machines connected that way, code runs in a sandbox, which helps keep the machine and data safe by limiting the files and sites that code can reach. When code needs more than the sandbox allows, she can turn it off. On Team and Enterprise plans an Owner can block this. If the command says her admin doesn't allow it, she keeps the sandbox on or asks an Owner.

The risk is broad. Unsandboxed code can do anything she can on that machine, including deleting files and sending her passwords and data to anyone. In **Auto** mode, Claude can also run code without asking her first.